When a suspicious claims pattern can be written as a SQL join and a threshold checked against a citable reference table, code can detect it directly. For such patterns the propose-detectors step of Anthropic's anthropics/healthcare fraud-detection skill drafts a `scripts/dNN-*.js` stub. A false-positive gate stands between that stub and any review of it. The skill calls this kind of output a deterministic detector proposal.